**I set `HTTPS_PROXY` on our Claude Code runners, so connections to the Agent Proxy should pass through the corporate proxy too, shouldn't they?**

They don't. In a Claude Code self-hosted environment (public beta, Team and Enterprise plans), the self-hosted Agent Proxy and your corporate egress proxy are separate things. The Agent Proxy is a proxy you run in your network that adds saved credentials to sessions' requests; it's in public beta and needs Claude Tag. The runner and its sessions connect to it directly and ignore `HTTPS_PROXY` for that connection, so runners need a direct path to it. Note also that the runner's `--agent-proxy-url` flag can't be combined with `--proxy-authorization-command` or `--proxy-authorization-file`.